**Which values can be missing? A decision guide for `anthropic_beta_agents` results**

Configurations that read Claude Managed Agents agents through the Anthropic Terraform provider's `anthropic_beta_agents` data source need to know which attributes are guaranteed and which may be empty. The schema settles this for five of them.

**Reading `execution_identity`?** Expect a value every time. This attribute is the execution principal for the agent's runs, and an agent whose runs carry no customer-named principal reports `{"type": "service_account"}`.

**Reading `model.effort`?** This one is also always present. It states how hard Claude works on each inference call, as one of `low`, `medium`, `high`, `xhigh` or `max`. An agent saved without an effort setting had it resolved to the per-model default at save time.

**Reading `multiagent`?** Allow for null, which marks a single-threaded agent. The attribute holds the multiagent orchestration configuration, and its nested attributes are `coordinator` and `multiagent_20261001`.

**Reading `archived_at`?** Null here means the agent is not archived, and a value gives the time of archiving. Archived agents appear only if the Boolean argument `include_archived` is set to true, because its default is false.

**Reading `model.inference_geo`?** The geographic region for model inference may be unset. In that case look to the workspace, since requests fall through to its `default_inference_geo`.

The null rule for `multiagent` makes a direct filter possible:

```terraform
data "anthropic_beta_agents" "all" {
  include_archived = true
}

output "single_threaded" {
  value = [for a in data.anthropic_beta_agents.all.items : a.id if a.multiagent == null]
}
```